`write:claude_tag` is the scope that lets an Enterprise Admin API key make changes through the Claude Tag API (beta, Claude Enterprise only). Its reach includes Claude Tag Bundle credentials that people added outside the API, such as in claude.ai. Any key with the scope can update or delete those credentials unless they are read-only, so limit who holds one.